Rafael's session edited several tracked files and stopped before committing. He asked the administrator to fetch the changes from the runner the next morning, and they were gone. The administrator wonders whether running one session at a time would have preserved them.

It would not. On a Claude Code self-hosted environment runner (public beta on Team and Enterprise plans), uncommitted tracked changes don't survive at either setting:

- At `--capacity` above one, the runner deletes per-session worktrees right after the `post-session` hook returns.
- At `--capacity 1`, the reused canonical clone is hard-reset or cloned again when the next session starts.

The `post-session` lifecycle hook, a script that runs after the Claude Code child exits and before workspace teardown, is the only chance to save uncommitted work. The administrator should add one to the `--hooks-dir` directory that commits the changes in each working tree and pushes a snapshot branch.